A smart-home assistant streams its replies and calls a client tool to change thermostat schedules. Substitute models are configured, yet one log shows a refusal, no second model and tool arguments that stop mid-value.

Server-side fallback on the Claude API (beta, header `server-side-fallback-2026-07-01`) doesn't retry a streamed refusal while a tool-use block is still open. This holds for client tools, server tools and MCP tools alike. The refusal is returned, and the open block's input can be cut off, so the assistant should check for a refusal before acting on those arguments. The refusal may still carry a token for a retry that the app makes itself.

A non-streaming request without a schema is retried at the same point. Tool support isn't the obstacle: a fallback model can call tools just as the requested model can.